**Q: I run a small advisory practice and I'm looking at the Claude for Financial Advisors plugin. My understanding is that it doesn't keep client data itself, and that nothing gets written into my other systems unless I sign off. Have I got that right?**

Yes, on both points. The Claude for Financial Advisors plugin holds no client data. It works in Claude Cowork by drawing live data, through third-party connectors, from the tools your firm already uses. Any write back to an external system, meaning any change sent out to one of those connected tools, is approved by the advisor, so that decision stays with you.